**Scope of the preserved-thinking check, by model?**

*Terse one: I maintain a router across several Claude models. Which of them can reject a thinking block because earlier history changed?*

Seven models are involved in the Claude API's preserved-thinking (history-editing) check: Claude Fable 5.2, Claude Mythos 5.2, Claude Fable 5.1, Claude Mythos 5.1, Claude Opus 5.6, Claude Sonnet 5.6 and Claude Opus 5.5. The check returns a 400 when the system prompt, tools or an earlier message changed since a thinking block was produced.

Every account is subject to it on Claude Fable 5.2, Claude Mythos 5.2, Claude Opus 5.6 and Claude Sonnet 5.6. Claude Mythos 5.1 joins that group on the Claude API, Vertex and Foundry. In the remaining cases, enforcement is certain only when `prefix_mismatch_behavior` is `"error"`. Claude Sonnet 5.5 thinking blocks are checked as well, with an uncertain 400 when that setting is unset.